**Okay, I've generated `ca.crt` and `ca.key` for our Claude Enterprise MCP tunnel and they're sitting in a folder. What wires them into the Helm install?**

Three actions finish the "Your own CA" option's wiring. First, work with an Owner of your claude.ai organization to add the certificate authority (CA) to the tunnel. Second, swap the `certificates` block in `values.yaml` for this one:

```yaml
certificates:
  caSecret: tunnel-ca
```

Third, hand the CA to the tunnel stack's setup component by creating the Secret that the block names. Run the command from the directory that holds both files:

```bash
kubectl -n mcp-tunnel create secret generic tunnel-ca \
  --from-file=ca.crt --from-file=ca.key
```

The namespace `mcp-tunnel` assumes the standard install name, so substitute yours if you chose another. Afterward, move `ca.key` to your secrets manager.